`max_uses`, `citations` and `cache_control` do not exist on the Claude Managed Agents web tools, which is one way they differ from the web search and web fetch server tools of the Messages API. Both products name their filters `allowed_domains` and `blocked_domains`. Managed Agents adds a cap of 64 entries per list and allows no path on `web_fetch` domains. In a migration from the Messages API, the settings stop being sent per request and are defined once on the agent.